**Q: I'm trying to get a feel for a New York neighborhood and the businesses in it. Does the Akil plugin for Claude have tools along those lines?**

Akil — New York City lists tools for both boundaries and businesses. Three begin with `akil_boundary_`: `akil_boundary_facts`, `akil_boundary_shape`, and `akil_boundary_activity_summary`. On the business side there are `akil_business_licenses` and `akil_business_location_context`, and the group also includes `akil_alcohol_proximity_summary`. Neighborhood context is among the subjects that Akil's marketplace listing says users can explore in Claude. Access to these public records is read-only, coverage is focused on New York City, and Akil does not make official agency determinations.